Ingrid, a site reliability engineer, wants to chart add-in crashes by version and needs to know what Claude for M365 logs when it crashes, and when it logs nothing.

The crash log record is what she is after. It travels with the add-in's other logs, either to Anthropic or to a custom collector, meaning an OpenTelemetry collector that her organization configures. It includes the type of error, any HTTP status, where in the add-in's code it happened, the add-in's version, and a session ID. The error text is not included, so her chart can group by type and version but not by message.

Sending is conditional. With a Claude account sign-in, the add-in sends the record only when the organization's settings have loaded and allow third-party analytics. In third-party platform deployments, it sends the record unless the add-in is managed from the Enterprise Admin Console.